**The `ap-processor` skill**

`ap-processor` is the skill in the Claude for Small Business plugin that works the bill pile end to end. It reads bills and vendor statements out of the AP (accounts payable) inbox, or from uploaded PDFs and phone photos. From each one it pulls out the vendor, the amount, the due date, and the line detail.